Most staff at Lena's architecture practice share the same Claude for Office setup, and only a handful need something different. She is unsure whether her service has to send back the full configuration for everyone, and whether an extra field could break things.

A bootstrap endpoint, the admin-hosted handler that the add-in calls at startup, answers with `200 OK`, `Content-Type: application/json`, and the CORS header `Access-Control-Allow-Origin: https://pivot.claude.ai`. The body is a flat JSON object. Every field is optional, so Lena returns only what differs for the user in question.

Extra fields are safe too. As the `claude-for-msft-365-install` bootstrap command explains, the add-in ignores unknown keys. An admin can therefore add a field that the current add-in version doesn't read yet, and it takes effect once a version that reads it ships.